Exception flagging is the part of contract to ledger extraction in Claude Cowork that leaves accounting judgment with the accountant. The prompt asks Claude to flag any executed contract that doesn't match a standard pattern, so standard deals flow through while unusual ones stop for review before booking. "Standard pattern" has no fixed meaning of its own here: it means whatever the ASC 606 policy memo in the working folder says it means.